Selecting content blocks by type, not by position, keeps Python code correct when Claude sometimes thinks and sometimes doesn't. The loop below walks `response.content` and outputs text blocks alone. The request, sent to `claude-opus-5-6` with the Anthropic Python SDK, leaves the choice of whether and how much to reason to Claude through its `thinking` argument, which turns on adaptive thinking.

```python
client = anthropic.Anthropic()

prompt = "A report double-counts refunds in some weeks. What could cause it?"

response = client.messages.create(
    model="claude-opus-5-6",
    max_tokens=16000,
    thinking={"type": "adaptive"},
    messages=[{"role": "user", "content": prompt}],
)

for block in response.content:
    if block.type == "text":
        print(block.text)
```